`"type": "prompt"` marks the prompt frame in Inference hooks, the Claude Enterprise-only feature in which Anthropic asks an organization's AI security server (an HTTPS service) for an allow or deny verdict. One prompt frame goes out per governed inference request, and it goes out before inference starts. Anthropic then waits. The wait ends in one of two ways: the server responds, or the verdict timeout elapses.